Staff at a commercial bakery sign in to internal apps through a login server on the company network. A developer there wants Claude to use the production-planning tools, and wonders whether to expose an unauthenticated recipe server at the same time.

A Claude Enterprise MCP tunnel reaches internal servers through routes, which are named entries pointing at internal URLs. Two kinds of destination are allowed: MCP servers that require OAuth and, where sign-in needs it, their authorization server. The recipe server has no OAuth, so it gets no route.

The login server does need one. An authorization server requires a route for OAuth sign-in through the tunnel in two cases: it sits inside your network, as the bakery's does, or its source-IP allowlist blocks Anthropic. The developer therefore adds one route for the planning server and another for the authorization server.